A follow-up turn that should reuse the Claude prompt cache repeats what came before: the same model, the same system prompt, the earlier messages with Claude's reply, and then the new question. In this Anthropic Python SDK call, `client` is an `anthropic.Anthropic()` instance, `SYSTEM` is the first turn's system prompt, and `r1` is the first response, whose request opted in with `None`.

```python
r2 = client.beta.messages.create(
    model="claude-opus-5-6",
    max_tokens=1024,
    cache_control={"type": "ephemeral"},
    system=SYSTEM,
    messages=[
        {"role": "user", "content": "List the main findings."},
        {"role": "assistant", "content": r1.content},
        {"role": "user", "content": "Which finding matters most?"},
    ],
    diagnostics={"previous_message_id": r1.id},
)
```

`cache_control` enables caching. The final argument, `diagnostics`, requests cache diagnostics and also works with `client.beta.messages.stream(...)`.